**`last_error` in the runner's `/healthz` body**

`last_error` shows why the last poll failed on a Claude Code self-hosted runner, the process that executes cloud sessions on your hosts in a self-hosted environment (public beta on Team and Enterprise plans). The field appears in the JSON body of `GET /healthz` and requires Claude Code v2.1.347 or later. Anyone who can reach the health port can read it, and its text can show host names and a proxy's or the server's words.